**How the /math-proof:siege judge composes a wave of queries**

In /math-proof:siege, a Claude Code skill of Anthropic's math-proof plugin, a judge sub-agent plans each round by writing queries: questions that each go to a fresh worker. A round's set of queries is a wave. DIR is the run directory, r is the round number, and the ledger is the run's list of PROVED, REFUTED and OPEN claims, whose headline claim is tagged [GOAL]. The judge's plan brief gives these steps.

1. Check whether a wave is needed. If and only if the material in hand fully establishes the goal, write `DIR/round{r}_DONE.md` with one line naming where it does so, and write no queries. Never write that file in a step that raises the goal to a stronger statement.
2. Otherwise write from 1 up to the round's cap of query files, numbered consecutively: `DIR/round{r}_q1.md`, `DIR/round{r}_q2.md` and onward.
3. Prefer spending most of the budget while the [GOAL] line is OPEN, since parallel queries are cheap and independent. Make them genuinely different attacks on the target, never one attempt reworded.
4. Aim at least half of the queries, rounded up, at open questions the run itself flagged in result files, OPEN ledger claims or gaps in the summary. Name the question inside the query and make its first line exactly:

```
kind: attempt
```

5. Have each attempt try to prove its question, refute it, or reduce it to something strictly easier. Surveying, re-deriving known ground and polishing the document do not count.
6. Make every query self-contained. The worker sees that file followed by the complete problem statement and nothing else, so include any prior result inline, splice long passages from the answer file with the shell, and leave the problem statement out.